**No chat bubble anywhere in the product**

An indie filmmaker's toolkit built on Claude has three panels. One produces scripts for batch-renaming footage or any other task a user describes, one renders a clip of any described scene, and one drafts documents that users then revise by request. Because nothing looks like a conversation, the developer expects the toolkit to count as restricted.

Claude Platform's promptable and non-promptable classes depend on what end customers can do, and promptable offerings return varied kinds of output. A coding assistant returns code and explanations for any feature, fix, or script described. A video generator returns a video of whatever scene was described. An open-ended drafting tool returns text on any subject that customers steer it to, as they request a document and direct edits to any part of it.

All three panels match these typical promptable offerings.